A tripwire test, as defined in the `CLAUDE.md` file of the anthropic-sdk-python repository, asserts no behaviour. It compares a hand-written list with the generated type it was derived from, and it goes red when the spec changes one without the other. The failure has to say what to update: the assertion message or a comment names the hand-written code to change, as `test_tracks_tool_input_type_alias_is_up_to_date` does.